`user.message` is the event type that carries a task into a Claude Managed Agents (beta) session. In Python, it is sent from inside the `with` block that holds the session's event stream open, and the client then reads events until `session.status_idle` shows that the agent has nothing more to do:

```python
with client.beta.sessions.events.stream(session.id) as stream:
    client.beta.sessions.events.send(
        session.id,
        events=[{"type": "user.message", "content": [{"type": "text", "text": task}]}],
    )
    for event in stream:
        if event.type == "session.status_idle":
            break
```